**My cost spreadsheet uses one tool overhead number for all the Claude 4.5 and 4.6 models. Is that exact?**

It is close, but the two versions differ by a token. When you send `tools`, the Claude API adds a system prompt that enables tool use. On Claude Opus 4.6 and Claude Sonnet 4.6, it is 497 tokens for a `tool_choice` of `auto` or `none` and 589 tokens for `any` or `tool`. On Claude Opus 4.5, Claude Sonnet 4.5 and Claude Haiku 4.5, the counts are 496 and 588. All assume at least one tool. Note that Claude Sonnet 4.5 is retired except on Amazon Bedrock (bedrock-runtime).